Hannah copies a working CI step from a colleague's repository into her own. On the colleague's runner, `claude ultrareview --trust-workspace` runs a review with no one present. On Hannah's build machine, which has an older Claude Code install, the flag isn't accepted.

The version is the thing to check. Before Claude Code v2.1.309, `claude ultrareview` didn't accept `--trust-workspace`, so the step needs v2.1.309 or later.

On a version that supports it, the flag trusts the folder for that single run, which suits scripts and CI jobs where the subcommand can't ask the trust question. It is meant only for code Hannah trusts, because git and Claude Code can then run programs named in the folder's git configuration and project settings.